Tomás maintains a large backend service that relies on dozens of libraries. He has watched AI tools suggest changes that assumed an old project layout or ignored a library the code depends on, and he wants to know what would stop that in a new tool his team is considering.

For GitLab, the answer given on its Claude Marketplace listing is GitLab Orbit. The listing pairs two components. GitLab Duo Agent Platform orchestrates Claude-powered AI agents, and GitLab Orbit keeps those agents grounded in three things: repo data, dependencies and current project context. The stated purpose is that the agents' actions stay accurate. Tomás's two complaints map onto that list, since the ignored library is a dependency and the outdated layout is a matter of current project context. The accuracy benefit is the listing's claim.